**I assume PDF Tools fills forms one at a time, so my CSV of entries won't help. True?**

That assumption is mistaken. PDF Tools, the Claude marketplace plugin for Claude Desktop and other local MCP hosts, can bulk fill many PDFs from CSV data, and its tool list includes `bulk_fill_from_csv`. It can also validate required fields before submission, and `validate_pdf` is among its tools. The reverse direction is covered as well: the plugin extracts structured data to CSV, with a tool named `extract_to_csv`. CSV therefore serves both as an input for filling forms and as an output format for extracted data.